**Security review worksheet: which December 2026 Claude Platform changes apply to you**

Answer each question about your own environment. The action beneath it applies only under the stated condition.

**1. Does any client or proxy use TLS 1.2 without P-384?**
Anthropic announced on December 18, 2026, that the TLS certificates for the Claude API, Claude Console, and claude.ai were changing to P-384 keys. Most clients needed no changes. If you answer yes, enable TLS 1.3 or P-384 now.

**2. If both fixes are possible, which one do you pick?**
Anthropic marked TLS 1.3 as the recommended option. It also stated on December 18, 2026, that the Claude API will require TLS 1.3 in the future, so a client that adds only P-384 still has that upgrade ahead.

**3. Do you pin Anthropic's certificates?**
If so, check the pins. Teams that pin were the second group named in the certificate announcement.

**4. Do you plan to call Claude Opus 5.6 while using zero data retention (ZDR) or a cloud platform?**
The model launched on December 21, 2026, requiring 30-day data retention unless the organization is eligible to use it with ZDR. Anthropic advised ZDR users and cloud platform users to check that they meet the requirement.

**5. Has anyone requested a key with the `read:academy` scope?**
That scope, on an Enterprise Admin API key, opens an Admin API endpoint added on December 21, 2026, for Claude Enterprise organizations. The endpoint shows which members took which Claude Academy courses and who completed them. An organization with HIPAA readiness enabled can't use the endpoint.